**Q: QuickBooks plugin for Claude. How do I install it?**

Start from Plugins in Claude and follow four steps:

1. Go to Plugins.
2. Search for QuickBooks.
3. Select Intuit QuickBooks.
4. Click Add.

The search term is just QuickBooks, while the entry you pick is named Intuit QuickBooks. Once added, the plugin lets you categorize QuickBooks transactions, reconcile accounts, and manage bills from Claude. It is available in the US on all plans, so use Claude on web or desktop when you add it.